`cache_control` is the field that marks a prompt cache breakpoint in a Claude API request, meaning the point up to which the prompt prefix is cached. Its `type` is `"ephemeral"`. With no `ttl` key, the entry gets the default time to live (TTL) of 5 minutes; adding `"ttl": "1h"` selects the 1-hour TTL.

```json
"cache_control": {"type": "ephemeral"}              // 5-minute TTL (default)
"cache_control": {"type": "ephemeral", "ttl": "1h"} // 1-hour TTL
```